# Checklist: supplying your own server certificate to an MCP tunnel

In a Claude Enterprise MCP tunnel, the proxy (`mcp-proxy`) presents a server certificate from a certificate authority (CA) that the tunnel trusts. The "Your own server certificate" option keeps the CA key out of the deployment, and `kubectl apply` and Kustomize installs need it. Complete these steps before you deploy. The commands assume the namespace `mcp-tunnel`.

1. **Create the CA.** In your certificate system, make a self-signed root CA that meets the tunnel's CA certificate requirements, and save its certificate as `ca.crt`. Use it for nothing but the tunnel. A person who holds a connect token (the token stored in the `tunnel-connect` Secret) and can obtain a certificate for your tunnel domain from this CA can impersonate your proxy.
2. **Issue the server certificate.** Have that CA directly issue `tls.crt` and `tls.key`, meeting the server certificate requirements. Take the domain from the tunnel's page, and name either the wildcard `*.<your-tunnel-domain>` or every route's hostname, such as `docs.abc123.tunnel.anthropic.com`.
3. **Add the CA to the tunnel.** Do this together with an Owner.
4. **Check the server certificate.** Go on only when the check passes.
5. **Give the certificate to the proxy.** Swap the `certificates` block in `values.yaml` for this one:

```yaml
certificates:
  serverCertSecret: tunnel-tls
```

Then run this from the directory with the certificate and key:

```bash
kubectl -n mcp-tunnel create secret generic tunnel-tls \
  --from-file=tls.crt --from-file=tls.key
```

If a CA that you made earlier for this option is already active on the tunnel, use its `ca.crt` and skip steps 1 and 3.

After the install, the expiry date is yours to track. This option deploys neither the setup component nor a renewal job, so nothing in the cluster renews `tls.crt` for you.